**How to examine a time series with the statistical-analysis skill**

These steps draw on the trend guidance in the statistical-analysis skill of Anthropic's Data Analyst plugin.

**1. Plot the raw series.** When checking for seasonality, meaning periodic patterns, the skill puts visual inspection first.

**2. Average by calendar unit.** Day-of-week averages show whether there is a clear weekly pattern. Month-of-year averages show whether there is an annual cycle.

**3. Smooth the noise.** The skill uses moving averages in Python:

```python
df['ma_7d'] = df['metric'].rolling(window=7, min_periods=1).mean()
df['ma_28d'] = df['metric'].rolling(window=28, min_periods=1).mean()
```

The 7-day version is good for daily data with weekly seasonality. The 28-day version smooths weekly and monthly patterns alike.

**4. Compare like periods.** Four period-over-period comparisons are listed: week-over-week (WoW), against the same day last week; month-over-month (MoM); year-over-year (YoY), which the skill calls the gold standard for seasonal businesses; and same-day-last-year, which compares a specific calendar day. The skill says to always use YoY or same-period comparisons when comparing periods, so that trend is not conflated with seasonality.

**5. Forecast with a simple method.** The skill offers four, intended for business analysts and not data scientists. A naive forecast sets tomorrow equal to today and serves as a baseline. A seasonal naive forecast sets tomorrow equal to the same day last week or last year. A linear trend fits a line to historical data and is only for clearly linear trends. A moving average forecast takes the trailing average as its prediction.